Every Friday, a head of purchasing looks at a list of small supplier follow-ups that her team meant to do and never reached. She wonders whether anyone has a name for this pile. Duvo, a startup that builds Claude-based agents for procurement and supply chain work, calls it "abandoned work." The term means processes worth millions that nobody runs because the day does not have enough hours. Anthropic's case study of Duvo describes the pattern among Duvo's customers: operations teams know what needs to happen, and they cover the top 20 suppliers and the most urgent issues. The long tail is left alone. It consists of hundreds of smaller actions, worth millions in aggregate, that never get touched.